**Finding which level supplies a channel's reply mode**

To learn which settings level a Claude Tag Slack channel takes its `reply_mode` from, a Terraform configuration reads an object with six nested attributes: `slack_channel`, `slack_parent_channel`, `slack_grid_channel`, `slack_workspace`, `slack_default` and `default`. The same set appears under `items.sources.model`. For reply mode, that read-only object is `items.sources.reply_mode`, part of the `anthropic_beta_claude_tag_slack_channels` data source in the public beta Anthropic Terraform provider.

```hcl
data "anthropic_beta_claude_tag_slack_channels" "one" {
  slack_workspace_id = "T0123ABCD"
  slack_channel_id   = "C0456EFGH"
  include_inherited  = true
}

output "reply_mode_level" {
  value = data.anthropic_beta_claude_tag_slack_channels.one.items[0].sources.reply_mode
}
```